A consultant started full history collection for every wallet in a client's Tres Finance org, then realized he had only needed current balances. He asks Claude to stop the job that is already running. That job is a commit, Tres's on-chain data collection run, and it was launched through the `tres-data-collection-commit` skill in the TRES Finance plugin for Claude Code.

Cancelling a running commit is out of scope for that skill, which covers confirming, triggering and reporting a commit. Instead of attempting the cancellation within it, Claude is told to mention that `killCommits` exists and to offer a handoff to another skill or to the TRES UI. The consultant therefore learns the name of the relevant operation and can choose where to continue.